Once the terms for Enterprise Frontier Safeguards (EFS, beta) are accepted, an Organization Admin may turn off Anthropic Human Review. Doing so for a workspace on Claude Platform or Claude Models on Google Cloud (Anthropic managed) starts an irreversible record of Anthropic personnel access to covered data in that workspace. Enabling EFS or attaching a customer-managed key does the same on those two platforms and also on Claude Platform on AWS. That per-workspace record is Access Transparency.